A `document` content block with a `file` source lets `$client->messages->create()` in the Anthropic PHP SDK read a file that was uploaded through the Claude Files API. The source array holds `'type' => 'file'` and the file's ID under the key `fileID`, spelled with a capital `ID`. A `text` block in the same user turn carries the instruction. Here `$file` is the object returned by `$client->files->upload()` (SDK 0.43.0 or later, no beta header).

```php
$message = $client->messages->create(
    model: 'claude-opus-5-6',
    maxTokens: 1024,
    messages: [['role' => 'user', 'content' => [
        ['type' => 'document', 'source' => ['type' => 'file', 'fileID' => $file->id]],
        ['type' => 'text', 'text' => 'Summarize this document.'],
    ]]],
);
```